An online bookshop runs a Ruby process that uses the Claude API for two jobs: answering shoppers and tagging catalogue entries overnight. The tagging job produces so many trace records that the shopper conversations are hard to find. The developer has considered filtering the records by hand afterwards.

The Anthropic Ruby SDK configures OpenTelemetry tracing per client, so one client can have tracing turned off. Passing `false` as the `open_telemetry` option of `Anthropic::Client.new` does this.

```ruby
client = Anthropic::Client.new(open_telemetry: {tracer_provider: OpenTelemetry.tracer_provider})
quiet_client = Anthropic::Client.new(open_telemetry: false)
```

The same option accepts either a hash of tracing settings or the value `false`. The developer sends shopper requests through `client`, which is given the app's tracer provider (the OpenTelemetry object that handles trace records, called spans), and sends the overnight tagging calls through `quiet_client`.